# Design Note: Who Should Track Long-Running Work in MCP?

Long-running work in the Model Context Protocol (MCP) has to be tracked by some party. SEP-1686, the tasks proposal created on 2025-10-20, examined what happens when each party is given that job without protocol support.

**The agent.** A server can divide one operation into start, status and result tools linked by a tracking token. An agent then has to perform the polling. SEP-1686 finds this both costlier than necessary and inconsistent, because only prompt engineering steers the agent to poll. The uncertainty merely moves: a client previously could not know if a response would arrive, and the application now cannot know if the agent will honor the server's specific contract.

**The host application.** A host cannot assume ownership of those split tools. The split is a convention that each server implements in its own way, with three tools on one server and possibly more where an operation has several complex steps.

**The server.** Where active task polling is unnecessary, a server can hide a workflow API behind a single tool call that polls until the result is ready. The cost is a server whose only purpose is polling other systems.

**An outside system.** Amazon's enterprise automation customers, who wanted to launch processes concurrently and gather results afterward, considered webhook-backed notification systems outside MCP and hoped to avoid building them. Healthcare and life sciences customers, whose analyses ran upwards of several hours and made retries undesirable, had no workaround determined.

SEP-1686 responded with a protocol primitive, the task, whose state and results can be queried by task ID.